`--help` works at two levels in the Anthropic CLI (`ant`), the shell tool for the Claude API. Directly after `ant`, it lists the resources that the CLI offers. Appended to a subcommand, it shows the flags which that subcommand accepts.

```sh
ant --help
ant messages create --help
```

The first line prints the resource list, and the second prints the flags of `messages create`. Any `ant` subcommand supports the second form.